Confirming that a Claude Enterprise cost breakdown adds up takes one extra request. Suppose the Usage and Cost Analytics API report was grouped by `claude_project_id` and `tags.claude_project[cost_code]`, the beta groupings by project and project tag for organizations with access to project tags. Dropping both values produces a single row for the entire date range. The grouped rows, collected from every page, should sum to that row, allowing for rounding in the final few decimal places. The field to add up is `amount`, which the Go and C# SDKs spell `Amount`.